One customer deploys on Amazon Bedrock, another on Azure-hosted Microsoft Foundry, and a third on Google Cloud, yet the product's browsing agent should use a single model. With the beta browser and computer use SDK toolsets for Python and TypeScript, the overlap across all supporting platforms is three Opus models, two Sonnet models and one Haiku model. They are Claude Opus 5.5, Claude Opus 5, Claude Opus 4.8, Claude Sonnet 5.5, Claude Sonnet 5 and Claude Haiku 5.5.